**Gaps in `user_prompt` events**

`user_prompt` is the event that represents a prompt in the OpenTelemetry export of Claude Desktop on third-party (3P). Even with content capture configured through `otlpContentCapture`, your collector doesn't get this event for some messages that people send. On Claude Desktop 5.11492.5 and later, the collector gets it for more of these messages. Don't rely on content capture alone to keep what people type.